**How To Keep a Long Python Tool Runner Session Within Bounds**

A codebase-analysis agent may make dozens of tool calls, each returning a large file. With the tool runner (beta) in the Claude Python SDK, which executes the tool-calling loop on the Messages API, four adjustments address that growth and none requires a manual loop.

**Cap the loop.** Set `max_iterations` so that the run as a whole is bounded.

**Recover from a cut-off turn.** When a long analysis is truncated, increase `max_tokens` and re-run that turn. Per-turn retries and parameter changes are part of what the runner permits.

**Cache or trim big results.** The runner lets your code mutate a tool result before it goes back to Claude. Add `cache_control` to a file's contents to use prompt caching, or transform the output so that only the relevant lines are returned.

**Compact the history.** Compaction condenses a conversation that has grown long. One route is server-side: enable the beta `compact-2026-01-12` and put a `compact_20260112` edit in `context_management`. The other route lets you pick the moment, for instance after finishing a directory, by calling `compact_before_next_turn()`. That method requires `anthropic` 1.7.0 or later and the beta `compact-2026-09-04` in place of `compact-2026-01-12`. Its TypeScript counterpart is `compactBeforeNextTurn()`, available in `@anthropic-ai/sdk` 0.127.0 and later under the same beta. Support for on-demand compaction varies by model and platform, so check the Availability listing at `https://platform.claude.com/docs/en/build-with-claude/compaction-on-demand` first.

Streaming is also supported by the runner, so an agent that shows its analysis as it is generated doesn't have to give up the runner for that.